**Q: An old tutorial told me to set a token budget for Claude's thinking. Does that still apply if I'm on Claude Opus 4.8?**

No. Claude Opus 4.8 rejects `budget_tokens` with a 400 error. So do Claude Opus 4.7, Claude Opus 5, Claude Opus 5.5, Claude Opus 5.6, Claude Sonnet 5.6 and Claude Fable 5, 5.1 and 5.2. On those models, replace the budget with adaptive thinking:

```json
"thinking": {"type": "adaptive"}
```

Your tutorial describes older models, which still accept `budget_tokens`. If part of your code calls one of them, one rule applies there: `budget_tokens` must be strictly less than `max_tokens`. A budget equal to or greater than `max_tokens` also produces a 400 from the Claude API.